A product marketer has heard that a colleague started rewriting the company's writing rules, yet nothing new shows up on the marketing SharePoint site. Unfinished versions may be sitting elsewhere in Microsoft 365. The search strategies of Tribe AI's Brand Voice plugin for Claude Cowork note that shared OneDrive folders may contain working drafts of brand materials. For its discover-brand skill, the plugin suggests two OneDrive searches: "brand" files in shared OneDrive folders, and a "style guide" shared with the organization. The wording is "may", so a draft is a possibility and not a certainty. The same strategies treat marketing and communications SharePoint sites as the most common location for brand docs and say to check those first.